A newsroom developer streams Claude's article drafts into an editor. Text starts promptly, but it then arrives too slowly for reporters on deadline. The measure at issue is output tokens per second (OTPS), the rate at which a response is generated between the first token and the last.

The Claude API offers two ways to get faster output once it starts. One is turning on fast mode for Opus 5.5. The other is moving jobs that need little reasoning, such as his headline reformatting step, to a smaller model.

The switch helps only if it doesn't make the model write more, because a model that writes faster can still finish later if it has to write more. He should compare total time to last token before and after, since a better rate alone doesn't prove an earlier finish. Fast mode can also change between model generations.